`sandbox_egress_restricted` is an error code that the Claude API's Delete Connector Request Block endpoint (`DELETE /v1/organizations/connector_request_blocks/{directory_connector_id}`) can return, with HTTP status 403. The code appears as the value of `error.details.error_code` in the response body. Beyond it, the endpoint can return the general HTTP errors that any method can return. Delete Connector Request Block is part of the beta Connectors API, which is for Claude Enterprise organizations only and excludes organizations with HIPAA readiness enabled.